A contractor named Tomás inherits a half-finished Zoom Team Chat integration from a marketing agency. The settings file is empty, and he needs to know which two values he cannot leave blank. The Team Chat environment variable reference in the partner-built Zoom plugin, part of Anthropic's knowledge-work-plugins repository, marks two keys as required. `ZOOM_CLIENT_ID` is the Team Chat app's OAuth identity, and `ZOOM_CLIENT_SECRET` is used for the OAuth token exchange.

Both values sit in the same place. Tomás opens Zoom Marketplace, selects the Team Chat app, and goes to App Credentials. He then copies them into the `.env` file:

```
ZOOM_CLIENT_ID=
ZOOM_CLIENT_SECRET=
```

These are the only two of the six standard keys whose Required column says "Yes".